Last quarter a weather-data company built its maintenance agent on Claude Fable 5.1 and left the settings alone. Now a manager wants a reference number to judge alternatives against. Anthropic's internal agentic-coding benchmark, 370 repository tasks graded by the repositories' own tests, includes one.

The released Claude Fable 5.1, working alone at `high` effort, solved 317 of the 370 tasks, a score of 85.7%. Effort is the Claude Platform setting that trades cost for intelligence, and `high` is the default for Claude Fable 5.1, so this matches the company's untouched configuration. The run took place on October 7, 2026, with one attempt per task. On the same benchmark, Claude Opus 5.5 alone at its default `medium` scored 86.6%, and Claude Fable 5.2 alone at `high` scored 93.5%. The company can test either candidate on its own repositories.